Every hour, a cron job at a museum audio-guide company saves a copy of the GitHub repositories that Claude may use from Slack and compares it with the previous copy. Its author built it as a home-made way to notice that access had been altered.

Those repositories belong to a Claude Tag Bundle, which holds a write access list (`repositories`) and a read-only list (`read_only_repositories`) and applies wherever the Bundle is attached in Slack. The platform already keeps a trace of such edits: changing a Bundle's repositories records an event in the Claude Tag Activity Feed. The developer can look for that event instead of inferring changes from hourly copies. The reference at https://platform.claude.com/docs/en/manage-claude/claude-tag-api/activity-feed-events identifies which event a repository change records. Reading the Bundle's repositories remains the way to see the current contents of both lists. The Claude Tag API is in beta and open only to Claude Enterprise organizations.